**The pre-release testing checklist: categories, Structure and Functionality**

The Testing Checklist in plugin-dev's command-development skill (anthropics/claude-plugins-official) is meant to be worked through before releasing a Claude Code slash command. Its six categories are Structure, Functionality, Edge Cases, Integration, Quality and Distribution. Structure asks for the file in the correct location, the .md extension, valid YAML frontmatter if present, and correct Markdown syntax. Functionality asks that the command appear in `/help`, have a clear description, execute without errors, and have working arguments, file references and bash execution (if used).